**/org-planning as a starting point for survey analysis**

The Human Resources plugin for Claude Cowork ships with /org-planning and other org-health skills. They serve as a starting point for engagement survey analysis because they are already structured to cluster open text, weight by frequency, and draft an action plan. Adding the plugin is optional for this workflow. If an admin manages plugins and Human Resources isn't available yet, skip the step, since the survey analysis prompt works without it.